Noor's removal script for Claude add-ons prints only "failed: 400" or "failed: 403", which gives the on-call engineers at her Claude Enterprise organization little to work with. She wants the logs to tell different failures apart.

The Plugins API's Delete Plugin endpoint, `DELETE /v1/organizations/plugins/{plugin_id}`, can return two specific error codes in addition to the general HTTP errors: `cmek_key_disabled` with HTTP status 400, and `sandbox_egress_restricted` with HTTP status 403. Each code appears as the value of `error.details.error_code` in the response body. Noor should parse the body and log that field next to the status. The status alone is ambiguous, because a 400 is also what comes back when the target Plugin is synchronized from a repository rather than held in a `manual` marketplace. Her handler should still cover the general HTTP errors, which any method can return.